Excited by what he has read, an accountant turned founder plans to switch on a set of AI tools and let the company more or less run itself. Anthropic's "The founder's playbook: Building an AI-native startup" supports part of his optimism. It says founders who effectively harness AI's research, automation and agentic coding capabilities can build a startup that operates with far more leverage than its headcount suggests. They also get to dedicate the majority of their time and bandwidth to the work that actually matters. The playbook attaches a caution, however: this work does not happen on autopilot. The founder orchestrating the AI tools needs to know how, and when, to apply them. Anthropic devotes the playbook's chapters after Chapter 02 to founders' goals and challenges and to applying AI tools at each stage.